Claude Sonnet 4 and Claude Opus 4 are two Anthropic models that were retired from the Claude API, as Anthropic announced on June 15, 2026. Retirement here means that all requests to either model on the Claude API return an error. An application that still calls Claude Sonnet 4 or Claude Opus 4 needs a different model ID.